The Description-Discernment loop, taught in Claude Academy's "AI Fluency for K-12 Educators" course, is the tight cycle in which fluent AI use happens. It runs in four moves. The person describes what they want, the model responds, the person discerns what is useful in that response, and then the person describes again, more sharply this time. Description is the name for the asking side of the cycle, and Discernment is the name for the judging side.